**Can I pull everything for creating a Managed Agents session out of `anthropic::types::beta::sessions` with a single `use` line? I figured `BetaMonetaryAmount` lived there alongside the budget type.**

You need two lines. In the Anthropic Rust SDK, the session types `SessionCreateParams`, `BetaManagedAgentsBudget` and `BetaManagedAgentsSessionAsyncToolsParams` come from `anthropic::types::beta::sessions`. The money types `BetaCurrency` and `BetaMonetaryAmount` come from one level up, `anthropic::types::beta`.

```rust
use anthropic::types::beta::sessions::{
    BetaManagedAgentsBudget, BetaManagedAgentsSessionAsyncToolsParams, SessionCreateParams,
};
use anthropic::types::beta::{BetaCurrency, BetaMonetaryAmount};
```

With those imports you can build the parameters for a Claude Managed Agents session, turn on async tools, and set a budget whose amount is a string in cents (`"500"` is $5). The matching method, `client.beta().sessions().create(params)`, adds its beta header itself.